**Q: I heard a DXC executive say only around 1% of insurance decisions are fully automated. Is that right, and what's the target?**

That matches what Bill Pieroni, DXC Technology's Global AI, Strategy & Growth Executive, said in Anthropic's customer story about DXC and Claude. His estimate was: "Right now in the insurance industry, about 1% of decisions are autonomous." He defined autonomous strictly: "I'm talking no one touches, no one thinks about it." For the future, he said, "My vision is that it goes to 50%." Reaching that level would be a fifty-fold jump in a business that makes millions of judgment calls per carrier. The 50% figure is Pieroni's vision and not a result DXC has reported.